The host-side custom tool, where your application's process answers a Claude Managed Agent's tool calls, is Anthropic's recommended pattern for any data source that requires a secret. It has four properties. The secret never enters the sandbox. The database, for example MongoDB, can sit in a private VPC. The agent is constrained to a fixed, audited set of queries. And there is no standing server to run, which makes it the lightest way to connect.